**`set-attributes` with `--ops` and `--tags` for Claude CMEK**

`set-attributes`, a subcommand of `az keyvault key`, tags an Azure Key Vault key you already own for Claude's customer-managed encryption keys (CMEK). It runs in the Azure CLI or Cloud Shell.

```bash
az keyvault key set-attributes \
  --vault-name <your-vault-name> \
  --name <your-key-name> \
  --ops wrapKey unwrapKey \
  --tags anthropic-org-<ORGANIZATION_UUID>=true
```

`--ops` narrows the key to `wrapKey` and `unwrapKey`. `--tags` overwrites whatever tags the current version has, so repeat any you want to retain as `name=value`. `<ORGANIZATION_UUID>` is your Anthropic organization ID in lowercase.